An office manager with no legal training has a marked-up vendor contract and wants to email the edits to the vendor this afternoon.

The vendor-agreement-review skill in the commercial-legal plugin of Anthropic's claude-for-legal repository places a gate before that step. Before proceeding to send redlines (proposed edits to the contract text) to the counterparty, Claude is told to read `## Who's using this` in the practice profile at `~/.claude/plugins/config/claude-for-legal/commercial-legal/CLAUDE.md`. If the Role there is Non-lawyer, the instructed message begins:

> Sending redlines is a legal act — the counterparty will treat every edit as our negotiating position. Have you reviewed this with an attorney?

A yes allows the work to proceed. A no leads to a brief that the user can bring to an attorney. The skill's rule is firm: "Do not proceed past this gate without an explicit yes."